An internal-tools developer at a publishing house is building a form where administrators paste the identifier of a storage entry they want removed. She plans to reject any input that lacks a known prefix, and she needs to know which values are legitimate.

Her form feeds the `external_storage_id` path parameter of Delete External Storage, the beta Claude API endpoint `DELETE /v1/organizations/external_storage/{external_storage_id}`. The parameter is a string holding the External Storage ID, which starts with `estrg_`, as in `estrg_01SDCCSbTxrXDpWc1phhtcfK`. One exception would break a strict prefix check. Through Claude Platform on AWS, storage whose `provider_config.type` is `aws` is identified by its bucket ARN instead, in the form `arn:<partition>:s3:::<bucket_name>`. If any of her administrators work through Claude Platform on AWS, the form has to accept that ARN as well as `estrg_` values.